**With `fallbacks` set on a Claude API message thread, how do I tell whether I can continue from a response?**

Run two checks, in order, after every response on the thread (message threads are in beta).

First read `stop_reason`. A value of `"refusal"` or `"schema_enforcement_failed"` means you shouldn't continue. Each calls for its own recovery through a new create request.

For any other stop reason, search `usage.iterations` for a `fallback_message` entry. When streaming, take it from the final `message_delta` event. No entry means you continue as usual, passing the response `id` as `previous_message_id`. An entry means a fallback model wrote the response. The API doesn't store such a turn, because a thread keeps one model, so that `id` can't be continued.